**Q: I wrapped `mcp.callTool` in `try-catch` in my Kotlin MCP client, so tool failures are handled, right?**

A `catch` block won't see them. In a Model Context Protocol (MCP) Kotlin client, a tool that fails doesn't throw; `callTool` returns a `CallToolResult` with the `isError` flag set. Check `result.isError` on every tool result and forward it to Claude by calling `isError(true)` on the Anthropic SDK's `ToolResultBlockParam` builder. Passing the flag on lets Claude read the failure message and try something else. Here `toolUse` is the `tool_use` block being answered and `result` is what `callTool` returned:

```kotlin
ContentBlockParam.ofToolResult(
    ToolResultBlockParam.builder()
        .toolUseId(toolUse.id())
        .content(result.content.filterIsInstance<TextContent>().joinToString("\n") { it.text })
        .apply { if (result.isError == true) isError(true) }
        .build(),
)
```